**Where should the step-by-step instructions go in an Agent Skill: the `description` or further down? I've been cramming the whole procedure into the description so Claude sees it early.**

Move the procedure out. The two parts of `SKILL.md`, the Skill's main file, have separate jobs. The `description` field in its YAML frontmatter is what Claude reads to choose one Skill from the available set, which can run to 100 or more, and every Skill has exactly one such field. Write enough there for Claude to work out when this particular Skill is the right pick. How the work actually gets done (steps, code, edge cases) belongs in the rest of `SKILL.md`. The description is also capped at 1,024 characters, so spend them on selection.